**Q: I've used the Stop hook in Claude Code. Is SubagentStop basically the same thing, just for subagents?**

That's correct. SubagentStop fires whenever a subagent created via the Task tool finishes. It behaves like Stop, the hook that fires when Claude finishes responding, and its configuration has the same structure, but the trigger is the subagent completing its action rather than the main agent. An example with a prompt-type hook:

```json
{
  "hooks": {
    "SubagentStop": [
      {
        "hooks": [
          {
            "type": "prompt",
            "prompt": "Evaluate the subagent's output. Verify the task was completed correctly and the results meet quality standards. If the output is satisfactory, respond with 'accept'. If issues exist, respond with 'reject' and explain what needs to be fixed."
          }
        ]
      }
    ]
  }
}
```

Use it to check subagent output against quality criteria, trigger follow-up actions from the results, or log subagent activity for debugging or auditing.